# Code Review: `run_tools` for a Claude API Application in Python

The function under review takes a Claude API response message, runs the tools that Claude requested, and returns tool result blocks, which carry each tool's outcome back to Claude. `run_tool` is the application's own function for executing a tool by name.

```python
def run_tools(message):
    tool_result_blocks = []
    for tool_request in message.content:
        tool_output = run_tool(tool_request.name, tool_request.input)
        tool_result_blocks.append({
            "type": "tool_result",
            "tool_use_id": tool_request.id,
            "content": tool_output,
            "is_error": False
        })
    return tool_result_blocks
```

**Keep:** the use of `name`, `input` and `id`. A tool use block exposes all three, and handing `name` and `input` to your own code is how the requested tool gets run.

**Change 1:** the draft treats every content block as a tool request. Select only blocks whose `type` is `"tool_use"` before looping.

**Change 2:** serialize the tool's output with `json.dumps` when filling `content` for a successful call.

**Change 3:** an exception currently escapes and leaves the request unanswered. Claude still needs a result block when a tool fails, with the error text as `content` and `is_error` set to `True`.

Revised version:

```python
def run_tools(message):
    tool_requests = [
        block for block in message.content if block.type == "tool_use"
    ]
    tool_result_blocks = []

    for tool_request in tool_requests:
        try:
            tool_output = run_tool(tool_request.name, tool_request.input)
            tool_result_block = {
                "type": "tool_result",
                "tool_use_id": tool_request.id,
                "content": json.dumps(tool_output),
                "is_error": False
            }
        except Exception as e:
            tool_result_block = {
                "type": "tool_result",
                "tool_use_id": tool_request.id,
                "content": f"Error: {e}",
                "is_error": True
            }
        tool_result_blocks.append(tool_result_block)

    return tool_result_blocks
```